Microsoft Foundry hosted on Anthropic is the Foundry option that lists Opus and Sonnet models for extended thinking, the legacy Messages API setting that sets a reasoning budget with `budget_tokens`. It shows Claude Opus 4.5 as available, and Claude Opus 4.6 and Claude Sonnet 4.6 as deprecated. Foundry hosted on Azure lists none of those three models for the feature. Claude Haiku 4.5 is the exception to the split, with available status under Azure hosting and under Anthropic hosting alike.